An admin panel for a car-sharing service needs two different reset controls for its fleet assistant: one that removes all delegation setup, and one that returns a single option to how it started.

In Claude Managed Agents, a beta feature behind the `managed-agents-2026-04-01` header, both controls send `null`, and its position decides the effect. As the value of `multiagent`, the field that configures handing work to other agents, `null` clears the whole block. As the value of one setting inside the block, it resets just that setting to its default. In Python:

```python
# Clear the entire block
client.beta.agents.update(agent.id, multiagent=None)

# Reset one setting only
client.beta.agents.update(
    agent.id,
    multiagent={"type": "multiagent_20261001", "workflows": None},
)
```

A reset is not always an off switch. The default for `workflows` is on, so the second call enables dynamic workflows.